A car-wash chain's membership bot tracks a boolean while events stream in, flipping it whenever something looks like a tool call. The flag sometimes carries over from the previous turn.

With the beta tool runner in Anthropic's TypeScript SDK, the finished message answers the question directly. After `finalMessage()` resolves, search its content blocks for one of type `tool_use`, which is how Claude's tool call appears:

```typescript
for await (const messageStream of runner) {
  const message = await messageStream.finalMessage();
  const hasToolUse = message.content.some((b) => b.type === "tool_use");
  // combine hasToolUse with message.stop_reason
}
```

The flag is read together with `message.stop_reason`. A tool call is safe to execute when the reason is `tool_use` or `pause_turn`. A tool call with `end_turn` means `break`, and with reasons such as `max_tokens` it means throwing an error that is not retried. A `refusal` (break) or `schema_enforcement_failed` (throw) ends the loop whatever the flag says.